**When the agent asks for an operation and your application must do it**

Partway through a Claude Managed Agents session, the agent may produce a structured request rather than carrying out an action. Claude is not executing anything at that point: the operation is left to your code, and sending the outcome back to the session is also your job. This request, run and return cycle is how user-defined tools work in the Managed Agents beta, where they are called custom tools.